A language school's IT lead writes a loop that applies one default access setting to every marketplace that it finds. Most succeed. The ones that belong to individual teachers are refused, although the key has `write:plugins`.

Broader permissions are not the answer here. The Plugins API for Claude Enterprise returns `403` for a request that uploads to, changes the served version of, or sets the default for a member's plugin or personal marketplace. The loop should skip those marketplaces, and a release step should likewise skip plugins that members own.

One write remains open: deleting a member's plugin is allowed, through `DELETE /v1/organizations/plugins/{plugin_id}`. Because `403` also means a missing scope, the lead's error handling considers both causes, the key's scope and who owns the target, before reporting a failure.